**When `task output swap refused` keeps coming back**

A repeating `task output swap refused` error in Claude Code means some process is replacing, linking, or removing entries under Claude Code's temp directory while the session runs. That directory holds the files that capture Bash command output, and Claude Code refuses to use a path that no longer leads to the file it created. To stop the repeats, set the environment variable `CLAUDE_CODE_TMPDIR` to a directory that nothing else manages, then restart Claude Code.